**Where do I find the slides, the guide and the workbook in the pK-12 Train the Trainer course? Are they all on one page?**

They are spread over two lessons of Claude Academy's "AI Fluency for pK-12: Train the Trainer" course. The deck and the facilitator guide share a single lesson named "Deck and facilitator guide", so you don't need to look for the guide separately from the slides. The learner workbook has its own place in the last lesson of the course. When preparing a session, open "Deck and facilitator guide" for your presenting materials, then go to the final lesson for the workbook that you give to participants.